A test analyst notices that one setup condition in a long hand-written test is out of date. The steps and tags took effort to get right, and he worries that an AI-made edit might disturb them.

The testdino-manual-tests skill addresses this directly. The skill belongs to the TestDino plugin in the anthropics/claude-plugins-community GitHub repository, and its instruction to Claude reads: "preserve existing fields on updates by sending only the fields that should change."

In his case, Claude would call `update_manual_test_case` with the new preconditions and leave the steps, tags, and other fields out of the request. The stated purpose is to keep what is already stored in TestDino. The skill's preferred flow also places inspection ahead of edits, using `get_manual_test_case` or `list_manual_test_cases` to look at existing cases.